**Q: I'm a little nervous about this. If I use the Google Merchant Center by Markifact plugin in Claude, I assume it just pushes edits to my products and shipping on its own. Is that how it works?**

Not according to its listing in the Claude marketplace, which says: "Every change waits for your approval." The plugin can make changes, though. The listing describes Markifact's Google Merchant Center MCP as doing three kinds of work. It finds disapproved products. It updates products, promotions and shipping. It also reports on product performance, price benchmarks and best sellers. So an update to a product, a promotion or a shipping setting is within what it does, but by the listing's account that update is held until you approve it.